**The Claude API seems to have two DELETE routes for unlinking a service account and a workspace, with the IDs in opposite order. Do they do different things?**

They remove the same membership and differ in which side they start from. Remove Workspace From Service Account is addressed from the service-account side:

```
DELETE /v1/organizations/service_accounts/{service_account_id}/workspaces/{workspace_id}
```

It mirrors the route that is addressed from the workspace side:

```
DELETE /workspaces/{workspace_id}/service_accounts/{service_account_id}
```

You don't need to call both to unlink one pair. For the service-account-side endpoint, authenticate with an OAuth access token that has the `org:admin` scope, as it does not accept Admin API keys.